Up to 80% less time spent writing reports is the result that Anthropic's case study reports for clients of Quillit, a qualitative research product developed by Civicom and powered by Claude. The wording varies within the case study, since one passage puts the reduction at over 80%. Among the benefits that followed Quillit's integration of Claude, time savings is the one described as the most dramatic.